`buyer-enablement-tools` is a skill in the Kowalah plugin, which is listed in the Claude marketplace for marketing team leaders. It addresses two questions: what buyers find and use before they talk to the company, and what the company can give them to make the case internally. The skill runs a buyer experience audit that looks at what AI assistants, search, review sites and communities say.